**How would I process Zoom WebSocket meeting events only for certain hosts and skip the rest?**

Return early from the message listener. The Zoom plugin, a partner-built Claude plugin in Anthropic's knowledge-work-plugins repository, shows this in its WebSockets event reference:

```javascript
ws.on('message', (data) => {
  const event = JSON.parse(data);

  const allowedHosts = ['host1@example.com', 'host2@example.com'];

  if (event.event.startsWith('meeting.') &&
      event.payload.object.host_id &&
      !allowedHosts.includes(getHostEmail(event.payload.object.host_id))) {
    return; // Skip this event
  }

  processEvent(event);
});
```

An event is skipped only when all three conditions hold: its name starts with `meeting.`, its object has a `host_id`, and the email that `getHostEmail` returns for that host is missing from `allowedHosts`. Everything else reaches `processEvent(event)`, including recording, user and webinar events, as well as any meeting event whose object lacks a `host_id`.